Compared with traditional tool use, programmatic tool calling on the Claude API changes who makes each tool call. Traditional tool use sends every call on a round trip through the model. With programmatic tool calling, Claude writes code, runs it in a code execution container (a sandbox for Claude's code), and that code calls the developer's tools. Multi-tool workflows then need fewer model round trips, finish with lower latency and consume fewer tokens. The feature requires the code execution tool at version `code_execution_20260120` or later.